A maintainer wants to check a newly added state's file and needs to know what it should be called, where it lives and which fields it must have. In the fraud-detection skill of Anthropic's healthcare plugin (GitHub repository anthropics/healthcare), `state-policy/CRAWL.md` defines this. Each config is `<state>.json`, named with the lowercase 2-letter state code, and it sits as a sibling to `ny.json`. It has the same shape as `ny.json`, with these fields:

```
name
kind:"state-policy"
state
index
fetchVia
out:"policy/<st>"
docs:[{title, detector, url, pp}]
```

The `docs` list holds one entry per Medicaid policy document found for the state. Claude writes one such file on each tick, or pass, of the crawl loop.